**What exactly is Kilo by Anaconda? I saw it on the Claude marketplace and couldn't tell if it's an editor or something else.**

Kilo by Anaconda is an AI coding agent. Developers and engineering teams use it to plan code, write it, debug it and review it. On the Claude marketplace at claude.com it is listed under the label "Agentic Engineering Platform" and described as powered by Claude. It isn't tied to a single editor: its listing names Kilo Desktop, VS Code, JetBrains and the CLI as the places where the planning, writing, debugging and review happen.